**`client.organization.plugins.list` and `client.organization.plugins.delete`**

`client.organization.plugins.list({ ...params })` in the Anthropic TypeScript SDK lists an organization's plugins by calling GET /v1/organizations/plugins, and it returns a `PluginsPageCursor`. Its sibling `client.organization.plugins.delete(pluginID)` deletes one plugin through DELETE /v1/organizations/plugins/{plugin_id} and returns a `DeletedPlugin`. The delete signature has a single argument, the plugin ID, with no params object after it.

```ts
const plugins = await client.organization.plugins.list({ ...params }); // PluginsPageCursor
const deleted = await client.organization.plugins.delete(pluginID);    // DeletedPlugin
```